**Naming the workspace in an AWS request to a Managed Agents session**

The Claude Platform on AWS address for posting events to a Claude Managed Agents session contains a region and a session ID but no workspace. Anthropic's example of this beta Send Events call states the workspace in a header instead, using the ID stored in `$ANTHROPIC_AWS_WORKSPACE_ID`. That header is `anthropic-workspace-id`, and it is sent alongside the AWS signing options:

```bash
--aws-sigv4 "aws:amz:$AWS_REGION:aws-external-anthropic" \
--user "$AWS_ACCESS_KEY_ID:$AWS_SECRET_ACCESS_KEY" \
-H "x-amz-security-token: $AWS_SESSION_TOKEN" \
-H "anthropic-workspace-id: $ANTHROPIC_AWS_WORKSPACE_ID"
```